An analytics vendor has switched all its self-hosted Claude Managed Agents environments on Google Kubernetes Engine (GKE) to the new sandbox API. An engineer starts converting existing objects by hand, one namespace at a time, and soon loses track.

Step 4 of the move from Agent Sandbox `v1alpha1` to `v1beta1` stores every object as `v1beta1` with one cluster-wide loop. It lists four resource types across all namespaces and applies an empty patch to each object:

```bash
for type in sandboxes.agents.x-k8s.io sandboxclaims.extensions.agents.x-k8s.io \
  sandboxtemplates.extensions.agents.x-k8s.io \
  sandboxwarmpools.extensions.agents.x-k8s.io; do
  kubectl get "$type" -A \
    -o jsonpath='{range .items[*]}{.metadata.namespace} {.metadata.name}{"\n"}{end}' |
    while read -r namespace name; do
      kubectl -n "$namespace" patch "$type" "$name" --type=merge -p '{}'
    done
done
```

If other applications use Agent Sandbox, their objects are migrated before this loop runs. The engineer fixes the cause of any refused patch and repeats the loop until every line ends in `patched (no change)`.